**The five evaluation metrics in the Claude Cookbook RAG guide**

Precision, Recall, F1 Score, Mean Reciprocal Rank (MRR) and End-to-End Accuracy are the five metrics that the Claude Cookbook's retrieval augmented generation (RAG) guide, published July 2, 2024, uses to evaluate a RAG system. The first four are retrieval metrics: they score the document chunks that the system fetches for a question. End-to-End Accuracy is the only end-to-end metric, and it scores the whole pipeline through to the generated answer.